**Resetting a session's thinking budget to its default**

To return a Claude Agent SDK for TypeScript session's thinking budget to the session default, a client sends an explicit `null` as `max_thinking_tokens`. Leaving the field out does not reset anything: from release 0.3.283 onward, an absent value keeps the budget where it was. Both cases apply to the `set_max_thinking_tokens` control request.